**Where each kind of review evidence comes from in Cowork**

A manager drafting engineering reviews in Claude Cowork matches the evidence wanted to a connector. Merged PRs, reviews given and incident response come from GitHub. Conversations that show someone leading, unblocking a colleague or driving a decision come from Slack. Shipped projects and epics, along with owned cycle outcomes, come from Linear, the one connector of the three that is optional for this task.